**Every install, checked against the new CA file**

Two clusters serving one Claude Enterprise MCP tunnel with a supplied server certificate both need a certificate signed by the replacement certificate authority (CA), as does any other install. The check on the renewed certificate uses the replacement CA's `ca.crt`, since the question is whether the new CA signed it. Renewing and checking in this way make up the step "Deploy a certificate from the new CA."